`terminated` is the final status of a Claude Managed Agents session. The session has ended, cannot be used any more, and the state is irreversible. Two different paths lead there: completion, or an unrecoverable error. For that reason `terminated` does not by itself signal failure, and the way to tell which case occurred is to fetch the session.